How does a Claude Managed Agents (beta) agent get at content that it cannot read directly as text? The approach depends on the file. When many files are packed into one, as with `logs.tar.gz` or `project.zip`, the agent can unpack them in its sandbox with bash; these are archives. When the content is non-text data, the agent can use tools appropriate to it; these are binary files.